A property management company fixed a typo in the description of its agent's door-unlock tool. The next day, unlock requests stopped waiting for staff approval, and no error had appeared anywhere.

In Claude Managed Agents, updates replace `tools`. The unlock function is a custom tool, run by the company's application, and the update sent it without its `permission_policy`. That silently resets the policy to the default, `always_allow`. Every update that sends `tools` has to include the policy again:

```json
{
  "tools": [
    {
      "type": "custom",
      "name": "unlock_door",
      "description": "Unlock a unit's front door remotely.",
      "input_schema": {
        "type": "object",
        "properties": { "unit": { "type": "string" } },
        "required": ["unit"]
      },
      "permission_policy": { "type": "always_ask" }
    }
  ]
}
```

With `always_ask` restored, the client approves each unlock through a `user.tool_confirmation` before running it.